The Google Cloud (Anthropic managed) version of Add a Telemetry Destination Workspace, the beta Claude endpoint that adds a workspace to a telemetry destination's list, goes to `claude.googleapis.com`. The URL includes the Google Cloud project and the `global` location before the usual endpoint path. The bearer token comes from `gcloud auth application-default print-access-token`, and the POST has no body.

```bash
curl https://claude.googleapis.com/v1/projects/$ANTHROPIC_GOOGLE_CLOUD_PROJECT/locations/global/claudeOrganization/invoke/v1/organizations/telemetry_destinations/$DESTINATION_ID/workspaces/$WORKSPACE_ID \
    -X POST \
    -H 'Content-Length: 0' \
    -H 'anthropic-version: 2026-10-21' \
    -H "Authorization: Bearer $(gcloud auth application-default print-access-token)"
```